**Q: I keep forgetting to type `/remote-control` when I open Claude Code. Can it just connect by itself every time?**

It can. Set the Boolean key `remoteControlAtStartup` to `true`, and Claude Code connects Remote Control automatically at the start of each interactive session:

```json
{
  "remoteControlAtStartup": true
}
```

In `/config`, the same option is the row **Enable Remote Control for all sessions**. With `false`, Claude Code waits until you run `/remote-control`. If the key is left unset, the auto-connect default applies.

Where you put the key matters. A `true` in a repository's project or local settings is ignored, so your user settings file, `~/.claude/settings.json`, is a suitable place for it.